A small team is building an agent that works through a legacy codebase for hours, refactoring modules and writing up its changes. They have no evaluation results yet and are arguing over which Claude model to wire in first.

The recommended starting point for most workloads is Claude Opus 5.6 (`claude-opus-5-6`), which is built for long-running agentic coding and knowledge work. That description matches the refactoring agent closely.

Claude Fable 5.2 (`claude-fable-5-2`) is the choice for demanding reasoning and long-horizon agentic work. It is also the next step when evals on Claude Opus 5.6 at higher effort still fall short. Effort is the parameter that steers how much the model thinks. A workable order for this team is to run their evals on Claude Opus 5.6, raise effort if results disappoint, and move to Claude Fable 5.2 if the gap remains.